**Q: Since MCP pages can have different TTLs, can I also mark page one of `tools/list` private and the rest public?**

No. The Model Context Protocol (MCP) 2026-07-28 specification says servers MUST apply the same `cacheScope` to all response pages of a given list request. `cacheScope` controls who may cache a response and is either `"public"` or `"private"`. If the first page of a `tools/list` response has `cacheScope: "private"`, every later page for that request MUST be `"private"` too. Of these two hints, only `ttlMs`, the freshness hint in milliseconds, may differ per page.

These two abbreviated pages follow the rule:

```
first page: { tools: [...], ttlMs: 300000, cacheScope: "private" }
final page: { tools: [...], ttlMs: 60000, cacheScope: "private" }
```